Step 4 of the Claude Security plugin's configuration interaction audit looks for disabling combinations by working backward from enforcement. For each enforcement point, a code location where a security check executes, Claude extracts the condition under which enforcement runs. The resolution order (such as precedence across sources and last-write-wins rules) and the normalization writes (one option's value rewriting another's) are applied first. The condition is then expressed over operator-set option values, because the operator sets the pre-normalization values and reasons about those.